Students, academics, clinicians and R&D teams are the four groups that one Claude marketplace listing names as its audience. The tasks it says the plugin is built for are checking what the evidence says on a clinical or scientific question, doing background research for a grant proposal, thesis or dissertation, and carrying out meta-analyses, systematic reviews and literature reviews. That listing belongs to SciSpace, which searches scholarly papers from within Claude.